**Q: I use Claude with the Zoom plugin and want something that transcribes our meetings automatically from a Linux server. Does the plugin have a walkthrough for that?**

It does. The partner-built Zoom plugin for Claude, in the GitHub repository anthropics/knowledge-work-plugins, includes a use-case guide titled "Transcription Bot (Linux)". The guide describes how to build a production-ready transcription bot with the Zoom Meeting SDK for Linux, and the bot's job is to transcribe Zoom meetings automatically. The file is `partner-built/zoom-plugin/skills/general/use-cases/transcription-bot-linux.md`. Its early steps cover generating tokens, initializing and authenticating the SDK in C++, joining a meeting, and starting raw recording so that the bot can subscribe to meeting audio.